`kubectl scale` on the `cma-dispatcher` Deployment restarts the dispatcher that manages sandboxes in self-hosted Claude Managed Agents on Kubernetes, after you stopped it to change its proxy or address for an upgrade from 0.16.0 or earlier:

```bash
kubectl -n cma scale deployment cma-dispatcher --replicas=1
```

Wait until the new settings have applied before you run it. Repeat the command for every environment, and edit nothing but the namespace. Your own workers and your clients start afterward, as the last step.